**Q: How are the checks organized in the Claude Enterprise security center? I mostly look after Claude Code and would like to see how that area is doing without reading the whole list.**

Claude Code has a group of its own. The security center, which compares your organization's Claude settings with Anthropic's recommended configuration, sorts its security controls into four groups: Org, chats, Cowork, and Claude Code. Every group displays its own count of controls that passed, so you can read the Claude Code result separately from the others.

The groups aren't limited to what you set inside Claude. Each one covers both Organization settings and settings that you manage through device management or Claude Code managed settings.